Three requests come back in one turn from Claude Opus 5.6: click the search box, type an issue number, look at the screen. The developer, who is automating a comic shop's desktop inventory program, isn't sure how many answers to send or what goes in them.

The computer toolset (`computer_toolset_20260801`) on the Claude API expects exactly one `tool_result` per call, placed in the next `user` message. Three calls mean three results, and every one of them echoes `"toolset_name": "computer"`.

| Call | Result content |
|---|---|
| `left_click` | `OK` |
| `type` | `OK` |
| `screenshot` | an image of the screen |

Only `screenshot` and `zoom` need an image. For every other member tool, `OK` suffices, so the executor has no reason to capture the screen for those results.